**Q: We already have an Informatica IDMC tenant. I assume that's all the Informatica plugin for Claude needs?**

No, the tenant is only one of two prerequisites. The plugin's listing in the Claude marketplace states: "Requires an Informatica IDMC tenant and the Informatica Catalog Discovery connector." IDMC stands for Intelligent Data Management Cloud, the Informatica product for which the plugin provides governed catalog discovery. Your existing tenant covers the first requirement, so the remaining piece is the Informatica Catalog Discovery connector. Both have to be in place for the plugin's work of finding tables, columns, files, glossary terms and policies, and of checking their ownership, certification, sensitivity and applicable policy.